**Q: How do I turn on a Claude model in our commercial AWS account for Claude Desktop on 3P? I was told each employee needs AWS Marketplace permissions to accept the license.**

A: Your users don't need the AWS Marketplace permissions. An administrator enables each model for the whole account:

1. Open the Amazon Bedrock console for the region you plan to set as `inferenceBedrockRegion`.
2. Go to the **Model catalog** and select a Claude model.
3. Submit the use case details if AWS asks for them.
4. Send one request to each model, for example from the console's playground.

That first request accepts the model's end user license agreement, and AWS enables the model for everyone in the account. AWS GovCloud (US) accounts follow a different order, beginning with the linked commercial account.